**Troubleshooting: the Harness Changes panel is empty or incomplete**

*Applies to:* eval reports for a Claude-powered app built with `/claude-api build-eval`, after a second variant directory such as `v1/` has been added by hand or by `/claude-api hillclimb`.

*Symptom:* The report builds without an error and shows scores for `v1`, but Harness Changes, the panel that explains what was edited in that variant, is blank or partly blank.

*Cause:* Non-baseline variants carry extra files that document the change. The report builder raises no error when they are absent and simply leaves the panel empty. Match what you see to the missing file:

| What is absent from the report | File to add to the variant directory |
|---|---|
| The rationale: a metric moved with no account of the cause | `change.md` |
| The diff view | `change.patch` |
| The cumulative diff versus baseline | `<name>.before.<ext>` and `<name>.<ext>` for each edited file |

*Fix:*

- Write `change.md` to say what changed and why. The first line that is not a heading becomes the variant's one-line description, so make that line a summary.
- Generate `change.patch` as a unified diff of the harness files that you edited. Cut it against the real source paths in the project.
- Drop a snapshot pair into the variant directory for every edited file. For an edited `prompt.txt`, the pair is `prompt.before.txt` and `prompt.txt`.

*A related symptom:* If the variant is missing from the report altogether, check the directory name. Only `baseline` and `v<N>` are read. A directory called `v1-better-prompt` or `variant_a` is ignored with no warning. Rename it to the `v<N>` form and move the descriptive wording into the first line of `change.md`.